**The New Look setting and the prompt cache clock**

The **New Look** setting in the Claude Code VS Code extension determines where the prompt cache clock, the countdown to cache expiry, displays its minutes. With New Look off, the clock icon shows the minutes left, such as **12m**. With New Look on, the icon stays hidden during the countdown, and hovering over the model name in the prompt box reveals the minutes. In that mode, changing the model, effort level, thinking, or fast mode lets the countdown continue, but the minutes are not shown until the next response.